To be told about Zoom session status changes, a WPF window needs a reference to the managed wrapper and a subscription to its event. The partner-built Zoom plugin in anthropics/knowledge-work-plugins sets up both inside the `MainWindow` constructor of its SDK wrappers guide, after `InitializeComponent()`:

```csharp
_sdk = ZoomSDKManager.Instance;
_sdk.SessionStatusChanged += OnSessionStatusChanged;
```

The file begins with `using ZoomVideoSDK.Wrapper;`, the namespace of the C++/CLI wrapper. The object stored in `_sdk` is that wrapper's singleton, the `ZoomSDKManager` class's `Instance`.